So that a business owner knows which default cutoffs need correcting, the first pulse report should open with a one-line note for any threshold that is still marked "confirm with owner". The win rate's green cutoff is an example of a value that carries this label. The rule comes from the thresholds file of growth-pulse, a skill in Anthropic's small-business plugin in the GitHub repository anthropics/knowledge-work-plugins.